**Q: Porting a Claude agent from Python to Rust. What's the Rust equivalent of the streaming tool runner?**

There isn't one. Anthropic's Rust SDK has no tool runner at all, so neither a streaming nor a non-streaming version exists. The tool runner is the beta helper, found in the Python, TypeScript, C#, Go, Java, PHP and Ruby SDKs, that automatically runs tools when Claude calls them, handles the request/response cycle and manages conversation state. In Rust you use the manual tool-use loop instead. That means your own code takes on the work the runner did in Python: handling Claude's tool calls, sending back the tool results and keeping track of the conversation.